A developer writing the architecture notes for a meeting-summary tool is listing what gets cached where. The tool sends transcripts along with a JSON schema for action items and uses one tool marked `strict: true`. He wants to know which of these pieces Claude Platform keeps.

Structured outputs have qualified eligibility for zero data retention (ZDR), and restrictions apply to Covered Models. Under that eligibility, prompts and Claude's outputs are not stored. The JSON schema is the only item cached, for up to 24 hours since it was last used.

The same terms cover strict tool use (`strict: true` on tools), because it runs through the same grammar pipeline as JSON outputs (`output_config.format`). His notes can describe both features in one entry: schema cached for up to 24 hours after last use, transcripts and summaries not stored, with the restrictions for Covered Models recorded alongside.